# How to check an `fto-triage` memo before relying on it

These steps compare a freedom-to-operate (FTO) triage memo with the requirements of the `fto-triage` skill in the ip-legal plugin of Anthropic's claude-for-legal repository.

1. **Look at the top.** The title should read "FTO Triage — First Pass (NOT AN OPINION)". Above it belongs the work-product header, taken from `## Outputs` in `~/.claude/plugins/config/claude-for-legal/ip-legal/CLAUDE.md`. A privilege marking applies when the user's role is lawyer; a non-lawyer is handled through the skill's non-lawyer gate.
2. **Confirm the Subject entries.** They should describe the product, name the technical detail relied on, give the jurisdictions where it is made, used, sold, offered or imported (per § 271), and say whether it is pre-launch, near-launch or shipping.
3. **Read Search scope for its limits.** Expect the databases, the query or approach, the date window and the jurisdictions covered. Expect also a list of what was not searched, which may include named-assignee sweeps, standards-essential patent (SEP) declarations, non-practicing entity (NPE) portfolios, design patents or foreign equivalents.
4. **Interpret an empty result correctly.** If no patents were identified and no patent database was accessible, the skill says that the next step is a formal search, not a launch decision.
5. **Verify the citations.** Each patent number, claim quote, date and prosecution fact has to be checked against the authoritative record: USPTO PatentCenter / PAIR, the EPO register or a national equivalent. The template warns, "Claim quotes are the most common error site — a single word changes the analysis." Its closing rule is "Do not cite a result you cannot open."